**Q: I run several tinydot sites. My understanding is that the Tinydot plugin can list them all and also check the content for problems. Correct?**

Correct, and each task has its own slash command. In the Tinydot plugin for Claude, /sites lists tinydot sites with their URLs and page counts, which gives you an overview of where each site lives and how many pages it has. The /review command handles the checking: it reviews site content for issues and improvements. With several sites, you could run /sites to see the list and then use /review to look over the content.